`aws sts get-caller-identity` is the AWS CLI command that verifies AWS credentials are working during setup for Claude on Amazon Bedrock's `bedrock-runtime` endpoint.

```bash
aws sts get-caller-identity
```

It is the last of three steps. The first is installing AWS CLI version `2.13.23` or newer. The second is supplying credentials, either with the AWS configure command or by opening **Command line or programmatic access** in the AWS dashboard and following the directions in the modal window.